Email Validation is the Enrichley feature for checking email addresses that a user already has, and it can be used on its own in the Enrichley plugin for Claude. Enrichley says it also checks catch-alls that other tools leave labeled "catch-all". Standalone single-email validation is priced at 1 credit per check, and it runs without a separate quote or confirmation.